"Where did this sentence come from?" asks a paralegal at a physician group, who has to defend a summary of lease and vendor terms to her boss. With the Contract Reasoning skill in Anthropic's experimental Claude for Healthcare plugin, the answer traces back to stored findings. The skill reads every contract in parallel extraction passes that use no tools, and reader agents rescue whatever those passes can't finish. Each cited finding is filed into a local SQLite database, and the chat answer is composed from those findings. According to the skill's README, every claim carries a quote that was verified against the source document at the moment it was recorded. The paralegal can therefore take any claim in the summary and look up its quoted passage in the contract itself.